**A folder of files as context for Claude**

A folder with files gives Claude reference material to draw on, and it can take three forms: a Claude project, a connected third-party cloud drive, or a folder on the user's computer. This is the approach meant for context that Claude should access selectively. The three forms do not behave identically. Claude normally reads a file when a task needs it, but inside a Claude project it can read all of the files in every chat.